Remote session endpoints in the Compliance API, which return transcripts such as Cowork sessions started on claude.ai web or mobile and Claude Tag sessions started in Slack, are limited twice. They count against the 600 requests per minute that all `/v1/compliance/*` endpoints share (per parent organization, or per organization for a standalone Claude Console organization), and they also carry a second request budget of their own. The local session endpoints, which cover sessions on users' machines, have no such extra budget.